A marketing spend row appears in the Sales & Marketing schedule of Anthropic's initiating-coverage skill but is absent from the schedule that follows it. That next schedule holds only headcount, compensation per head, personnel costs and other costs, then a total and the total's percentage of revenue. It is the General & Administrative (G&A) template of Task 2 (Financial Modeling), part of the equity-research plugin in the financial-services repository, with rows labeled `G&A Headcount` through `Total G&A` and `% of Revenue`.